A tunnel can be listed in the Claude Console and still pass no traffic, because something in your own network has to be running and dialed in with the tunnel token. That piece is the tunnel stack. Your infrastructure points to the deployment tool: a Kubernetes cluster calls for Helm, and a single host calls for Docker Compose. The choice doesn't limit how credentials are provisioned, since the programmatic-access flow and the manual flow are available in both. MCP tunnels on Claude Platform are in research preview.